October 22, 2026 is the run date behind two DeepResearch Bench II charts in Anthropic's cost-and-intelligence guide for the Claude Platform: the caching chart and the effort chart. Both show Claude Fable 5.1, Claude Opus 5.5, and Claude Sonnet 5.5 at the effort levels also used in the November 3, 2026 measurement. The caching chart takes those runs' requests and re-prices them with all input tokens at the uncached rate. Cache breakpoints in those requests were placed by the evaluation harness.